**Since the supported models aren't the same on the two Foundry hostings, I guess each has its own fallback credit header as well?**

No. The header choices are given once for Microsoft Foundry, with no split by host. Any of these four enables fallback credit, the beta that lowers the cost of retrying a refused Claude request on another model through the Messages API:

- `fallback-credit-2026-07-01`
- `server-side-fallback-2026-07-01`
- `fallback-credit-2026-06-01`
- `server-side-fallback-2026-06-01`

You're right about the models. Microsoft Foundry (hosted on Azure) lists Claude Opus 5.5, Claude Opus 5, Claude Sonnet 5.6 and Claude Sonnet 5.5, while Microsoft Foundry (hosted on Anthropic) lists ten models. Branch on the host when choosing a model; the header can stay the same.